**The Claude Code section of a group's policy**

The **Claude Code** section of a group's policy lets an organization that has a parent organization test Claude Code's browser sign-in, in place of the Entra broker, with one group first. Turn on both **Allow sign-in from Claude Code in terminals and IDEs** and **Allow Claude Code to sign in with the browser instead of the Entra broker** in that section, rather than under **Organization settings > Products > Claude Code**.